`granular-scopes.md` is a reference file in the OAuth skill of the Zoom plugin, a Claude plugin kept under `partner-built/zoom-plugin` in Anthropic's knowledge-work-plugins GitHub repository. Its full path is `partner-built/zoom-plugin/skills/oauth/references/granular-scopes.md`. The file consists of tables that pair each Zoom API endpoint with its granular OAuth scopes, the permission strings tied to that endpoint. It cites developers.zoom.us/docs/integrations/oauth-scopes-granular/ as its origin, and the products it covers include Contact Center, Docs and Marketplace.